Before setting a terminal-agent score beside the public Terminal-Bench leaderboard, check how it was produced. One set of Anthropic results is comparable neither with that leaderboard nor with the Claude Opus 5.5 system card's Terminal-Bench 4.0 numbers, which come from Claude Code at `max` effort. It used version 3.0, 74 tasks, `high` effort, and custom shell and file editor tools instead of the built-in ones, and a single run can move by 5 to 11 points. These are the Terminal-Bench 3 runs on Claude Managed Agents from August 27 to 28, 2026.